**100,000 cached tokens plus a short question: what will usage say?**

*Sanity check on Claude prompt caching. The large context is already in the cache, nothing new gets cached, and my user message is 50 tokens, placed after the breakpoint.*

Expect these values in the Claude API usage data:

* `cache_read_input_tokens`: 100,000
* `cache_creation_input_tokens`: 0
* `input_tokens`: 50

The request processes 100,050 input tokens in total, which is the three fields added together. The 100,000 tokens count as reads because they come before the breakpoint and were cached earlier. The creation field is 0 because this request writes nothing new. Only the user message lands in `input_tokens`, since that field counts tokens after the last cache breakpoint.